**Why do Claude's Python examples test `b.type == "text"` rather than just grabbing whatever comes back first?**

Because a Messages API response's `content` is a list of blocks, each carrying a `type`, and the check selects the text by that type instead of by position. With `response` returned from `client.messages.create(...)`, this expression gives you the first text block's text:

```python
text = next((b.text for b in response.content if b.type == "text"), "")
```

The generator keeps only text blocks, `next` takes the earliest one, and the trailing `""` is the fallback, so you get an empty string when no text block exists. It stops at the first match. To see every text block, loop over the list:

```python
for block in response.content:
    if block.type == "text":
        print(block.text)
```